**Messages and connectors in `chat_cowork_unified_metrics`**

In the List User Activity endpoint of the Claude Enterprise Analytics API, `chat_cowork_unified_metrics` holds two objects, `chat` and `sessions`. Under the rule announced November 20, 2026, a session starts when Claude first successfully runs a Bash command, creates a file, or edits a file in a chat on a UTC day. Messages count in `chat` before that moment and in `sessions` after it, so `message_count` can be higher or lower in each. In most chats, `connectors_used_count` and `distinct_connectors_used_count` split the same way, and each can be higher or lower when added across both objects.